High volume, tight specifications, and rapid exchanges all point toward the same choice on Claude Fable 5.2: `low` effort, the smallest setting for how much the model thinks and spends in tokens. A pool of fast, intelligent subagents is an example. When that work is agentic, pair the setting with system prompt instructions to complete the entire task, because early stops become more likely at lower effort. The same pairing applies to agentic work that runs at `medium`.